**`Client::from_env()`**

`Client::from_env()` creates a client in the Anthropic SDK for Rust (the `anthropic` crate, in public beta). It takes no arguments and reads the API key from the `ANTHROPIC_API_KEY` environment variable. The call is followed by the `?` operator:

```rust
let client = Client::from_env()?; // reads ANTHROPIC_API_KEY
```

The resulting `client` is the value used to send requests to the Claude API, such as `client.messages().create(params).await?`.